Reviewing what goes into a customer's bucket setup is possible for a platform team that provides Anthropic's Enterprise Frontier Safeguards (EFS) to companies, because the setup comes with files that the team can look over. These are the bucket setup files. Consider a team working on a customer's bucket: it can find the bucket through lookup, reuse a workspace that is already linked, and review the setup files, all three being parts of EFS bucket lookup and setup.